**Adding a note or breaking down tags on a Sentry issue**

Leaving a note on a Sentry issue means posting `{"text": "..."}` to its `comments/` path, and a GET there reads the notes. Un-merging relies on grouping hashes, available at `hashes/`. Tag data comes at three levels: keys with counts, the top values of one key, and a paginated list of every value.

```
GET /api/0/organizations/{org}/issues/{issue_id}/tags/
GET /api/0/organizations/{org}/issues/{issue_id}/tags/{key}/
GET /api/0/organizations/{org}/issues/{issue_id}/tags/{key}/values/
```

All of these issue sub-paths are documented by the `sentry-api` skill reference in Anthropic's claude-tag-plugins repository.